An auction-house app that estimates lot values is auditing its Claude calls. Several request templates cap reasoning at a fixed token count, and the team needs to know which ones will survive upcoming model changes.

That cap is `budget_tokens` in the Messages API `thinking` object, and its status varies by model:

- On Claude Opus 4.6 and Claude Sonnet 4.6 it is deprecated.
- On Claude Fable and Mythos 5, 5.1 and 5.2, Claude Opus 4.7 and later, and Claude Sonnet 5 and later, it is removed, and sending it returns a 400.

All of these models should use adaptive thinking instead, which takes no token budget:

```json
"thinking": {"type": "adaptive"}
```

A template on Opus 4.6 that still carries a budget would start failing once pointed at Opus 4.7 or newer. Only models older than Opus 4.6 and Sonnet 4.6 keep `"type": "enabled"` with `budget_tokens`.